The browser use tool, Claude's toolset for reading and operating webpages in an application-run browser, has notable gaps on Microsoft Foundry (hosted on Azure). Its Messages API model list there contains no Claude Fable model and no Claude Mythos model. Claude Opus 5.6 is left out too, so the Opus versions on offer are Claude Opus 5.5, Claude Opus 5, and Claude Opus 4.8. Claude Sonnet 5.6, Claude Sonnet 5.5, Claude Sonnet 5, and Claude Haiku 5.5 are supported.